When Rust code needs to add a domain to a Claude Tag bundle or see which domains the bundle has, both requests go to `/v1/organizations/claude_tag/bundles/{bundle_id}/domains`. In Anthropic's Rust SDK, the `GET` comes back as `Page<BetaClaudeTagBundleDomain>` through `list(DomainListParams)`. The `POST` comes back as a single `BetaClaudeTagBundleDomain` through `create(DomainCreateParams)`. These beta methods sit on `client.beta().organization().claude_tag().bundles().domains()`.

```rust
// params is a DomainListParams
// awaiting returns Page<BetaClaudeTagBundleDomain>
client.beta().organization().claude_tag().bundles().domains().list(params).await
```